An HR systems coordinator at a design agency wants each new hire to get an email and switch on their own Zoom account by following a link. She asks the agency's developer which way of creating accounts behaves like that.

According to the "User and Meeting Creation Chain" guide in the Zoom plugin for Claude (`anthropics/knowledge-work-plugins`), the action to send with `POST /users` is `create`. It sends an activation email to the user, who activates the account by clicking the email link. The guide calls this action best for standard provisioning.

The account is not active until that click, and the guide's example code reflects this in the object it returns:

```javascript
status: 'pending'  // User needs to activate via email
```

Any meeting for the new hire is created later in the guide's flow, after activation.